**Who decides how long Claude Fable 5.2 reasons before answering, me or the model?**

The model decides, and you steer. Claude Fable 5.2 uses adaptive thinking, a mode in which the model determines how much thinking a request needs. It is always on for this model. Your control is the effort parameter, which guides how deeply Claude Fable 5.2 thinks. Leave it unset on the Claude API and Claude Fable 5.2 uses its default, `high`.

Developers coming from earlier Claude models may remember extended thinking, the manual mode configured with `budget_tokens`. That mode belongs to earlier models. On Claude Fable 5.2, adaptive thinking is the only thinking mode, so adjust effort where you once would have set a token budget.